**Worked example: choosing a target version of the Anthropic Java SDK in late March 2025**

A Java team runs version 0.4.0 of the Anthropic Java SDK (`anthropic-sdk-java`). It adopted that release, dated 2025-02-24, because it added Claude 3.7 and support for thinking. The team now has four new requirements and wants the lowest version that meets them all.

*Requirement 1: call Claude through Vertex.* Vertex support, together with Amazon Bedrock support, was added in 0.6.0 (2025-03-05). The floor rises to 0.6.0.

*Requirement 2: disable tool calls on some requests.* Support for disabling tool calls was part of 0.6.0 as well, so the floor does not move.

*Requirement 3: pass files as `Path` objects.* File params started to accept `Path` and `InputStream` in 0.7.0 (2025-03-06). The floor becomes 0.7.0.

*Requirement 4: use a message accumulator and catch stream errors by type.* The message accumulator helper and the exception type for SSE (server-sent events) both shipped in 0.9.0 (2025-03-25), along with convenience methods for some response headers. The answer is therefore 0.9.0.

Before upgrading, the team checks its version of Jackson, the JSON library. Detection of binary-incompatible Jackson versions began in 0.7.0, and 0.9.0 made the client throw on an incompatible version while also supporting a lower one. The path from 0.4.0 to 0.9.0 also crosses two breaking releases: the multipart form-data refactor in 0.6.0 and the package and class renaming in 0.8.0 (2025-03-13).